**Shaping and shortening a Claude response in July 2024**

Two goals came up together in one evaluation question written for Claude 3-era models: steering what a reply says and keeping it brief. Steering was done by supplying text in the `content` field of an `assistant` message, a technique called pre-filling. Brevity came from capping output length with the `max_tokens` parameter. The question belongs to the evaluation set of Anthropic's Claude Cookbook guide "Retrieval augmented generation", published July 2, 2024, and describes practice for that model generation.